A session deleted after a dream's creation leaves the job without one of its transcripts, and Claude Managed Agents reports that as `input_session_unavailable`. Dreams (research preview) also depend on their input memory store, which can cause trouble in two ways. A store that is bigger than the pipeline's size limit produces `input_memory_store_too_large`. A store that someone archived or deleted once the dream existed produces `input_memory_store_unavailable`. These three input problems are told apart by reading the dream's `error.type`, which can carry other values too.